**Why Claude Desktop and the terminal show different Claude Code versions**

You may update the `claude` command in your terminal and find that local sessions in Claude Desktop still run the version they ran before. The reverse also holds: updating the desktop side does not change the terminal command. Two steps bring a newer Claude Code to local sessions: update Claude Desktop, then begin a new session. The mismatch exists because the desktop app downloads and maintains a separate copy of Claude Code for local sessions in its **Code** tab.